**My Go script walks a Claude Managed Agents session's event history with `for iter.Next()`, and then the loop simply ends. How would I tell whether something failed along the way?**

Call `iter.Err()` once the loop is over. `client.Beta.Sessions.Events.ListAutoPaging` in the Anthropic Go SDK returns an auto-paginating iterator, meaning that it fetches further pages of events for you. Three methods make up the polling pattern: `Next()` advances, `Current()` hands you the event with its `Type` and `ID`, and `Err()` is the check that follows the loop.

```go
iter := client.Beta.Sessions.Events.ListAutoPaging(ctx, session.ID, anthropic.BetaSessionEventListParams{})
for iter.Next() {
    event := iter.Current()
    fmt.Printf("%s: %s\n", event.Type, event.ID)
}
if err := iter.Err(); err != nil {
    panic(err)
}
```